Seven items are requested of a buyer submitting an initial indication of interest (IOI) in a sell-side M&A process. The buyer proposes a valuation range as enterprise value and says whether consideration is cash, stock, earnout or rollover. It states its financing sources and certainty, its key due diligence requirements, an indicative timeline to close, and any conditions or contingencies. It also briefly describes itself and its strategic rationale. This list forms the IOI Requirements in process-letter, a skill that Anthropic ships in the Investment Banking plugin of anthropics/financial-services.